**How does a tool parameter become optional?**

In a Claude API tool definition, a parameter is optional when it is defined under `properties` but left off the mandatory list. Take a `get_weather` tool: the temperature scale can be skipped, yet when given it must be one of two strings.

```json
"unit": {
  "type": "string",
  "enum": ["celsius", "fahrenheit"],
  "description": "The unit of temperature, either 'celsius' or 'fahrenheit'"
}
```

The place to look up is mandatory because the schema says `"required": ["location"]`; `location` is a string with a `description` as well. The keywords doing this work are `enum` and `required`, inside the JSON Schema object called `input_schema`.